**Line-by-line annotation: a refusal check in the Anthropic Python SDK**

The program below calls the Claude API and copes with a refusal, meaning a successful response that carries no answer or a partial one because a safety classifier (a check on requests and responses) declined the request.

```python
client = anthropic.Anthropic()

response = client.messages.create(
    model="claude-opus-5-6",
    max_tokens=1024,
    messages=[
        {
            "role": "user",
            "content": "How do I prevent buffer overflows in C?",
        }
    ],
)

if response.stop_reason == "refusal":
    details = response.stop_details
    explanation = details.explanation if details else None
    print(explanation or "This request was declined.")
else:
    for block in response.content:
        if block.type == "text":
            print(block.text)
```

**The call.** `client.messages.create` is an ordinary request to `claude-opus-5-6` with `max_tokens=1024`. Nothing in it is specific to refusals.

**The `if` line.** The comparison `response.stop_reason == "refusal"` runs before anything reads `response.content`. That value of `stop_reason` is the sign of a refusal.

**The two assignments.** `details` takes `response.stop_details`, and the conditional expression sets `explanation` to `None` when `details` is missing.

**The first `print`.** The user sees the API's explanation when one exists and the app's own sentence when it doesn't. This branch never prints content, so any partial output is discarded.

**The loop.** Only responses that were not refused get here, and only blocks whose `type` is `"text"` are printed.

**What the program leaves undone.** Detection and messaging are the first of two steps. The second is choosing a way to retry on another model. Resending to `claude-opus-5-6` is a poor plan, because the same model usually declines the same request again.